`enabled`, `allowed_domains` and `blocked_domains` control different aspects of `agent_toolset_20260401` in Claude Managed Agents. `enabled` takes `true` or `false` and applies to any individual tool of the eight, as in this `configs` entry:

```json
{ "name": "web_search", "enabled": false }
```

The two domain settings are restrictions for the web tools, `web_search` and `web_fetch`, and limit which sites those tools can reach.